Two divisions of a retail group each have their own Slack workspace and their own Claude organization. Jonas, a merchandiser, works in a channel that both divisions share. He can use Claude in his division's channels, but here his mention returns: "This channel is shared among several Claude workspaces, so Claude cannot respond here".

The reply comes from Claude Tag, the Claude app that handles `@Claude` mentions in Slack. The channel spans more than one workspace inside a Slack Enterprise Grid. Claude can answer in such a channel when every workspace belongs to one Claude organization and an admin hasn't turned it off. When the workspaces are connected to different Claude organizations, Claude posts this message instead of answering.

Jonas should take the question to an internal channel that belongs to a single workspace, or to a DM, and mention Claude there.